**Q: What copyright rights am I giving away with the claude-tag-plugins CLA, and to whom?**

Section 2 of the claude-tag-plugins Individual Contributor License Agreement (CLA) v2.2 is the copyright grant. Subject to the agreement's terms, you give a license to Anthropic and to recipients of software that Anthropic distributes. That license is perpetual, worldwide, non-exclusive, no-charge, royalty-free, and irrevocable.

The licensees may reproduce your Contributions (the original work you intentionally submit), prepare derivative works of them, publicly display and publicly perform them, sublicense them, and distribute them. Those rights also extend to such derivative works. Outside the license that the agreement grants, you reserve all right, title, and interest in your Contributions.